**Questions and answers about the Snowflake listing for Claude**

*Which tools does the Snowflake listing in the Claude marketplace name?*
It names two. Under the heading "Tools", the listing on claude.com gives Cortex Agents first and Cortex Search second.

*What product does the listing describe?*
The entry is titled simply "Snowflake", and the product behind it is the Snowflake MCP server. MCP is short for Model Context Protocol. A user can add the server to Claude through the "Add to Claude" link on the listing page.

*Is it limited to structured data?*
No. The listing states that the server retrieves unstructured data as well as structured data, and that it takes both from the user's Snowflake account. It describes that retrieval as secure and easy.

*Does a query have to be written in SQL?*
A user of the Snowflake MCP server can use natural language to execute SQL queries, so a request can be phrased in ordinary words instead of in the SQL database query language.

*Who benefits from natural-language queries, according to the listing?*
The listing says that everyone does. It claims that running SQL through natural language makes analytics accessible to all, and it singles out business users as part of that group.